**I suspect some middleware of ours rewrites the system prompt between turns. Is there a low-risk way to catch that on the Claude API?**

Log `thinking_mismatch_allowed` entries. On September 14, 2026, `input_transformations` gained this second entry type under the `thinking-binding-controls-2026-08-01` beta header. Each entry names a thinking block that failed the prefix check but still reached the model unchanged, because the API didn't enforce the check on that request. The entries help you find edits to `system`, `tools`, or earlier messages, which covers your middleware theory. Once you have tracked down those edits, you can enforce the check with `prefix_mismatch_behavior`.